The Supersei CRM connector, which links Claude to the Supersei sales CRM, lists tools for leads, tasks and related records. Lead tools include `create_lead`, `assign_lead`, `change_lead_stage`, `add_lead_flags`, `add_note` and `bulk_delete_leads`, alongside `bulk_enroll_in_sequence`. Tasks have `complete_task` and `cancel_task`, and meetings have `cancel_meeting`. Campaign tools include `create_email_campaign` and `cancel_campaign`. The list also contains `create_custom_field` and `create_company`.